In Claude Desktop on third-party (3P) deployments, some values sent by a bootstrap server wait for the user's approval before taking effect. The wait is skipped by default when the server's address was set through machine-scoped device management, and an administrator can override that default with `trustBootstrapDelivery`. The same value applies without asking anyone if it comes from the Enterprise Admin Console, an MDM profile or the local configuration file. Keys that behave this way carry the label "Consent required".